Starting a run in Claude Managed Agents (beta) takes two steps: you create a session, and then you exchange events with it. The first step is `client.beta.sessions.create(...)` in Python (`POST /v1/sessions` over HTTP, `ant beta:sessions create` on the CLI). Together the steps replace the Claude Agent SDK's `query(...)` or its `async with ClaudeSDKClient(...)` block.

```python
session = client.beta.sessions.create(
    agent={"type": "agent", "id": agent.id, "version": agent.version},
    environment_id=environment.id,
)
with client.beta.sessions.events.stream(session.id) as stream:
    client.beta.sessions.events.send(
        session.id,
        events=[{"type": "user.message", "content": [{"type": "text", "text": "What's the weather in Tokyo?"}]}],
    )
    for event in stream:
        if event.type == "session.status_idle":
            break
```